### Identifying one context category in a TypeScript Agent SDK session

The system prompt and tools appear as `system_prompt`, `system_tools` and `system_tools_deferred`; MCP rows as `mcp_tools`, `mcp_tools_deferred` and `mcp_instructions`; and the remaining rows as `custom_agents`, `memory_files`, `skills`, `messages`, `autocompact_buffer`, `compact_buffer` and `free_space`. These strings are the listed values of the optional `id` on `categories` rows in `SDKControlGetContextUsageResponse`, which `getContextUsage()` returns in the TypeScript Agent SDK. Reading `id` takes v0.3.304 or later, and an unknown value from a newer Claude Code should be handled as if it were missing.

```typescript
// q is the Query object that query() returned
const { categories } = await q.getContextUsage();
console.log(categories.find((c) => c.id === "free_space")?.tokens);
```